The hiring-screener skill in Anthropic's small-business plugin has a fair-screening reference that makes a practical case for scoring only against the rubric, the skills, experience and requirements in the job post. It argues that the approach yields a better shortlist. In its words, "The strongest field hire in a trade often has the worst resume in the stack." Each point of score that goes to presentation is one that did not go to whether the applicant can do the job.